**About one GPU-hour to calibrate a binder screen**

About one GPU-hour is what it takes to calibrate the screen by itself with the binder-gauntlet PD-L1 sample from anthropics/life-sciences. No binders are designed in this mode. Only the reference panel, the set of positive, negative and other control sequences for PD-L1, goes through the screen. This calibration corresponds to Part 3 of the skill's `rubric.md`.